**Q: MCP server published on NPM. How do I run it from a Claude Code plugin?**

Run it as a stdio server through `npx`. A stdio Model Context Protocol (MCP) server is a local child process that Claude Code talks to over stdin and stdout, and the plugin-dev mcp-integration reference names NPM packages as one of the cases it suits best. Its example runs the filesystem server package:

```json
{
  "filesystem": {
    "command": "npx",
    "args": ["-y", "@modelcontextprotocol/server-filesystem", "/path"]
  }
}
```

Here `command` is `npx`, and `args` holds `-y`, the package name `@modelcontextprotocol/server-filesystem`, and then `/path`. Claude Code spawns the process with that command and those arguments.